Having inherited a real estate listings codebase from an acquired company, a security-minded engineer found instructions for agents stored in its `.claude/skills` directory, written by people he has never met. He hopes that one configuration switch will hide them.

Self-hosted Claude Managed Agents has a related setting, `git.repository_skills`, but it does less than he wants. Setting it to `false` only stops the server from pointing agents to the repository's skills. Agents can always read those skills, whatever the setting says.

This matters because anyone who can commit to a repository can instruct the agent through that directory. The engineer shouldn't treat `false` as a barrier, and he should check who can commit to the repository before he attaches it to a session.